An operations team has stopped using a vendor's system, and Elena, the Owner, wants Claude in Slack to lose the logins for it everywhere at once without forgetting past work.

In Claude Tag, the Claude app in Slack, those credentials sit in a bundle. Elena opens the bundle's page and chooses **Delete bundle** from its menu. This revokes the bundle's credentials everywhere it applied. Memory, routines, and transcripts are not removed.

Two side effects deserve a check. Sessions that are already running may keep a revoked credential for a short window before the change propagates, so the cutoff isn't guaranteed to be instant. And if the bundle was a channel rule's only bundle, that rule's environment is removed along with it. A Claude Tag admin could also delete the bundle, unless a channel rule names it, in which case only an Owner can.